**We've got an effort cap in our MDM policy and a different one in managed-settings.json. Which does Claude Code use, and can devs override it with `--settings`?**

Claude Code applies the lower of the two. For `maxEffortLevel`, source rank doesn't decide the outcome: the lowest cap found in any admin source is the one in force. Admin sources are remote settings, MDM or OS-level policies, and managed settings files.

Developers can move the cap in one direction only. When someone sets a lower cap in their own settings or passes it with `--settings`, Claude Code applies that lower value. No source can raise the cap, so a higher value from a developer or from another admin source doesn't lift it. This requires Claude Code v2.1.267 or later.